# Review: token verification plan for a Claude Tag gateway

A team is connecting a gateway through Claude Tag's federated agent access and submitted this plan for verifying Claude's tokens. The console stored the gateway address as `https://gateway.example.com`.

```
Issuer:     https://identity.anthropic.com
Audience:   compare raw aud claim to "https://gateway.example.com/"
Algorithms: any
Keys:       fetch once; reject on unknown kid
Replay:     reject any jti seen before
```

**Issuer: blocking.** The bare host rejects every token, including the connection check's. Use exactly `https://identity.anthropic.com/agents`, with the path and without a trailing slash.

**Audience: blocking.** There are two errors. The `aud` claim is a JSON array with one element, so use the library's audience option instead of a raw string comparison. The expected value is also wrong: the stored address is `https://` plus the lowercase host, with no path or trailing slash.

**Algorithms and keys: change.** Accept ES256 only. Take the keys from the JSON Web Key Set (JWKS) named in `https://identity.anthropic.com/agents/.well-known/openid-configuration` and pick one by `kid`. When a `kid` is unknown, refetch the JWKS first and reject only afterward.

**Replay: remove.** The `jti` claim is the token ID, and repeats are expected. Claude reuses a token for a session's requests to the same gateway for about five minutes, or until the gateway answers 401 to it; a plain 403 doesn't refresh it. This rule would reject almost all traffic. Depend on the signature, audience, expiry, and subject checks.

The corrected lines:

```
Issuer:     https://identity.anthropic.com/agents
Audience:   library audience option, https://gateway.example.com
Algorithms: ES256
Keys:       select by kid; refetch JWKS on unknown kid before rejecting
Replay:     no per-request detection
```